**Can Claude change my Excel workbook, or only explain it?**

It can change it. Claude for Excel, one of the Claude for M365 add-ins that work inside Microsoft 365 apps, both reads and writes. That applies to five kinds of spreadsheet content: cells, formulas, formatting, pivot tables, and charts. With a workbook open, you could ask Claude what an existing formula does, then ask it to write a new formula, format a range of cells, or build a pivot table and a chart from your data. You make these requests in a chat with Claude inside Excel.